**Q: We save Claude Tag domain entries to JSON as a backup. To restore one from our Go service, can we send the saved object as the update body unchanged?**

Trim it first. A domain entry that you read from the Claude Tag API includes response fields such as `type`, `id`, `bundle_id`, `read_only`, `created_at`, and `updated_at`. When you send an entry back as an update, include only `match` and `action`, which the Go SDK calls `Match` and `Action`.

One field inside `match` has to go as well: `match.condition`, an extra Common Expression Language (CEL) condition that the API can't set. It's `Match.Condition` in Go and C#, and `request_match.condition` in Rust. The Claude Tag API is in beta and is available to Claude Enterprise organizations only.